**The two calls in a routing workflow**

A routing workflow makes two separate calls to Claude. The first is categorization: the application sends the user's input along with a categorization prompt that asks Claude to classify the content type. The second is specialized processing: based on the category that Claude returned, the application picks the specialized prompt written for that category and uses it to generate the actual content. Classification and generation therefore happen in different requests.